**Links in our Zoom Virtual Agent iOS integration sometimes open when or where we don't expect. I assumed one generic navigation rule would cover normal links, `_blank` links and `window.open` alike. Is that right?**

No. For URLs that open unexpectedly, the virtual-agent iOS troubleshooting guide in the partner-built Zoom plugin (part of Anthropic's knowledge-work-plugins repository) recommends explicit handling instead of one blanket rule. It says to branch explicitly in `decidePolicyForNavigationAction`, the delegate method where a navigation's policy is decided. It also says to handle the `_blank` and `window.open` paths as separate cases, so they get their own handling in your code.